Students on a web-development bootcamp's help bot keep getting advice that misses framework releases from mid-2026. The bot runs on Claude Opus 4.7, and the instructor who maintains it wonders whether another Claude model knows more recent material.

The figure to compare is the reliable knowledge cutoff: the date through which a model's knowledge is most extensive and reliable. For Claude Opus 4.7 it is January 2026, and every model in the current lineup has a later one:

- **October 2026:** Claude Opus 5.6 and Claude Sonnet 5.6
- **June 2026:** Claude Fable 5.2 and Claude Haiku 5.5

A release from May 2026 predates all four of those cutoffs. One from September 2026 predates only the cutoffs of Claude Opus 5.6 and Claude Sonnet 5.6, making those two the better match for recency. Release notes newer than October 2026 should be supplied in the prompt on any of these models.